**`inference_geo`: agent setting and session override**

`inference_geo` is the Claude Managed Agents field that determines where model inference runs, and it was added on August 7, 2026, as a data residency control. It is set inside the `model` object when the agent is created, which pins the inference geo for that agent. A single session can override the agent's value.